The Claude for Healthcare plugin connects five hosted MCP servers: CMS Coverage, ICD10 Codes, NPI Registry, Clinical Trials and PubMed. The README of the anthropics/healthcare repository describes them as "Hosted, no setup," and each is reached at its own URL. The plugin references these servers from its `.mcp.json` file, which sits in the `plugins/healthcare/` folder.